**Q: I only grab MCP server configs from repos and docs pages, so I'm safe from malicious installs, right?**

Not necessarily. SEP-1024, the Model Context Protocol (MCP) proposal created on 2025-07-22, lists arbitrary code execution as an attack vector of one-click local MCP server installation, and notes that attackers can hide harmful commands in server configurations and spread them through legitimate channels, including repositories, documentation and social media. It also flags social engineering: users grow comfortable running anything labeled an "MCP server" without examining it properly, which leaves them open to malicious configurations. A familiar-looking channel or label doesn't make a configuration safe, so read the command your client shows you before approving it.